Blocking file and network calls are scattered throughout the Python service that Noor maintains for a delivery company. She has started sketching a shell script to split the cleanup into ten chunks and start an AI helper on each.

Claude Code can take that request as a natural prompt. The prerequisite is a subagent (a helper agent) defined to run in an isolated worktree, a separate working directory for the repository:

```
# .claude/agents/worktree-worker.md
---
name: worktree-worker
model: haiku
isolation: worktree
---
```

With that definition in place, Noor writes:

"Migrate all sync IO to async. Batch the changes and launch 10 parallel agents with worktree isolation. Each agent should test its changes end to end, then put up a PR."

The prompt states the change, the number of agents, the isolation, the testing expectation and the pull request deliverable.